**No skills or Add option in Claude.ai when uploading the Prior Auth Review skill**

*Trying to upload the Prior Auth Review sample skill, but I can't find skills or any Add button in Claude.ai. Does that mean I can't use it?*

Not necessarily, since there's a setting to check first. As an individual Claude user, search Settings for "Code execution" and make sure that it's turned on. The advice differs if you're on a Team or Enterprise plan: contact your team admin. When skills and Add are visible, open skills in Claude, select Add, choose the upload option, and pick the zip file of the Prior Auth Review sample skill that you've reviewed and adjusted for your workflow.